**Q: Managed Agents + site allowlists: which platforms, which models?**

Three platforms, all models, Beta status. Web domain restrictions in Claude Managed Agents are offered on the Claude API, Claude Platform on AWS, and Claude Models on Google Cloud (Anthropic managed).

You set them with `allowed_domains` or `blocked_domains` on the `web_search` and `web_fetch` entries of the agent toolset, and the `managed-agents-2026-04-01` beta header is required. Watch the Google Cloud name closely: Claude Models on Google Cloud (Google managed) is a different offering, and Managed Agents is not listed for this feature there. The same goes for Microsoft Foundry. Those two platforms support domain restrictions through the Messages API, where the feature is Available for all models.